**Decision guide: reducing how much Claude thinks**

Thinking adds latency, and the right way to cut it on the Claude API depends on the model. You have two main controls: prompt instructions, and the `effort` parameter, which guides thinking depth. Find your case below.

**Claude Fable 5.2: lower the effort level.** Skip the think-less prompt on this model. In Anthropic's testing, telling it to answer directly without deliberating failed to stop its thinking at `medium` effort and above.

**Claude Sonnet 5.6: begin with `low` effort.** If you want less thinking after that, add the prompt that was tested on that model.

**Claude Opus 4.6: either control is an option.** This model might think extensively, inflating thinking tokens and delaying responses. You can drop `effort` to a lower setting, which cuts overall thinking and token usage. You can also constrain the reasoning in words: have it pick an approach, commit, and reopen the decision only when new information directly contradicts its reasoning.

**General case: tell Claude when thinking is worthwhile.** A large or complex system prompt can lead Claude to think more often than you want. An instruction like this one addresses it:

```text
Thinking adds latency and should only be used when it will meaningfully improve
answer quality - typically for problems that require multistep reasoning. When in
doubt, respond directly.
```

Check the model-specific cases first, since effort can be the better control depending on the model.